**Writing a parser for Claude's chat project analytics. Is the 200 body a bare array of projects?**

No. A successful call to Get Chat Project Usage (`GET /v1/organizations/analytics/apps/chat/projects` in the Claude API) returns a JSON object with two top-level fields. `data` holds the array of per-project activity rows, and `next_page` holds an opaque cursor string for the following page, or null when nothing remains. With each row trimmed to two fields, the shape is:

```json
{
  "data": [
    { "project_id": "project_id", "project_name": "project_name" }
  ],
  "next_page": "next_page"
}
```

Read your rows from `data`, then check `next_page`. The endpoint needs a Claude Enterprise plan and a key with the `read:analytics` scope.